Geekbot, an assistant for Slack and Microsoft Teams, names 17 tools in its Claude marketplace listing. In alphabetical order they are:

```
create_out_of_office
create_poll
create_standup
delete_out_of_office
delete_report
edit_out_of_office
edit_report
get_current_user
get_poll_participation
get_poll_results
get_standup_participation
list_out_of_office
list_polls
list_reports
list_standups
list_team_members
post_report
```

Using Geekbot with Claude requires a Geekbot paid plan.